**Q: My error handler for updating organization API keys only checks the HTTP status. Is there something more specific in the Claude API's response that I can branch on?**

There is. The beta Update API Key endpoint, `POST /v1/organizations/api_keys/{api_key_id}`, has its own error codes, and each one arrives as the value of `error.details.error_code` in the response body. The status alone can't tell them apart, since two codes share HTTP 400 (`org_api_key_limit_exceeded` and `workspace_api_key_limit_exceeded`) and two share HTTP 403 (`api_key_requester_unconfirmed` and `sandbox_egress_restricted`). Keep your status handling as a fallback, because this endpoint, like any Claude API method, can also return the API's general HTTP errors.